**Q: I've scripted a few edits to our Claude Tag Bundle Domains, and fields I omit stay put. So to flip one from allowing a host to blocking it, I can send `action` alone, right?**

No, `action` is the exception. A Bundle Domain allows or blocks requests in sessions that can use a Claude Tag Bundle, and Update Bundle Domain in Anthropic's beta Organization API changes one:

```http
POST /v1/organizations/claude_tag/bundles/{bundle_id}/domains/{domain_id}
```

You are right that the update is partial. Any field you leave out is unchanged, and that holds for fields inside `match` as well. A request that changes `action`, however, must also send `ports`, `methods`, and `path_patterns`. The Bundle Domain keeps its identifier through the update, so your script can go on using the same `domain_id`.